**`inference_geo` must match between coordinator and roster**

`inference_geo` is subject to a uniformity rule in Claude Managed Agents multiagent setups, where a coordinator agent has a roster of member agents. The key sits in each agent's `model` object and pins the geography serving its model requests. Either the coordinator and every roster member carry the same value, or all of them leave it unset. A coordinator on `"us"` with a member on `"global"` breaks the rule, and so does a pinned coordinator with an unpinned member.